**Q: How do I put a Managed Agents deployment on hold in Rust and bring it back later? I searched for a `resume` method and found nothing.**

The pair of methods is `pause` and `unpause`. In the Anthropic Rust SDK, the beta accessor `client.beta().deployments()` changes a deployment's state with three methods, and each one sends a POST:

- `pause(DeploymentPauseParams)` goes to `/v1/deployments/{deployment_id}/pause`.
- `unpause(DeploymentUnpauseParams)` goes to `/v1/deployments/{deployment_id}/unpause`.
- `archive(DeploymentArchiveParams)` goes to `/v1/deployments/{deployment_id}/archive`.

```rust
// params is a DeploymentUnpauseParams
client.beta().deployments().unpause(params).await
```

Awaiting any of the three returns a `BetaManagedAgentsDeployment`.